An indie game developer has put together a short teaser and needs it in two forms: a regular video file and a looping animated image. He would also like a quick look at how it appears before committing to the final files.

Picsart Media Studio, a plugin in the Claude marketplace, handles both previewing and exporting. Its listing gives this example prompt under "Preview and Export":

"Show me a few frames, then render it as an MP4 and a GIF."

The order in the prompt fits his need: a few frames come first as a check, and the render follows in two formats, MP4 and GIF. If the frames reveal a problem, the listing says every result is an editable scene, so he can refine the teaser and render it again.